`"disabled"`, as the thinking type of a Claude Messages API request, rules out `block_binding`. That object, available under the beta header `thinking-binding-controls-2026-08-01`, tells the API how to treat replayed `thinking` blocks that fail the preserved-thinking check because earlier turns changed. No Claude model accepts it when thinking is disabled, so this combination is always a 400:

```json
"thinking": {"type": "disabled", "block_binding": {"prefix_mismatch_behavior": "drop_block"}}
```